A no-code agent builder has a model dropdown and a platform dropdown. Its developer is adding a "tokens per job" field and wants to show it only for supported combinations.

The field maps to task budgets, an advisory token allowance for a full agentic loop, sent in `output_config.task_budget` with the beta header `task-budgets-2026-03-13`. The supported models are:

- Opus: `claude-opus-5-6`, `claude-opus-5-5`, `claude-opus-5`, `claude-opus-4-8`, `claude-opus-4-7`
- Sonnet: `claude-sonnet-5-6`, `claude-sonnet-5-5`
- Haiku: `claude-haiku-5-5`
- Fable: `claude-fable-5-2`, `claude-fable-5-1`, `claude-fable-5`
- Mythos: `claude-mythos-5-2`, `claude-mythos-5-1`, `claude-mythos-5`, `claude-mythos-preview`

The feature is in beta on the Claude API, Claude Platform on AWS, Microsoft Foundry, and Claude Models on Google Cloud, in both the Anthropic managed and Google managed offerings. The builder can check each selection against these two lists and label the field as beta.